**I'm new to this and keep guessing at what to post on Threads. Is there a way to have Claude help me try out different opening lines properly?**

Look at `threads-content-experiments`, a skill in the Threads Insights - Automations.app plugin from the Claude marketplace. It designs a bounded organic test on Threads, meaning a test with set limits that runs on organic content. Four things are named as subjects for such a test: hooks, topics, formats and calls to action. Your opening lines are hooks, so they fall under the first of these. The same skill could later design a test comparing topics, post formats or calls to action.